Microsoft Graph Explorer is where a Microsoft Entra Global Administrator without a Claude account adds the two apps that Claude's Microsoft 365 connector uses. After signing in, the administrator first consents to the `Application.ReadWrite.All` permission, which the requests need. This request adds M365 MCP Client for Claude:

```http
POST https://graph.microsoft.com/v1.0/servicePrincipals

{"appId": "08ad6f98-a4f8-4635-bb8d-f1a3044760f0"}
```

The next one adds M365 MCP Server for Claude:

```http
POST https://graph.microsoft.com/v1.0/servicePrincipals

{"appId": "07c030f6-5743-41b7-ba00-0a6e85f37c17"}
```